`{"type": "self_hosted"}` is the `config` of a self-hosted environment in Claude Managed Agents (beta). Sessions in such an environment accept a single resource type, `memory_store`, and it has to be given when the session is created. The other two types, `file` and `github_repository`, are rejected there, so AddResource (`POST /v1/sessions/{session_id}/resources`) cannot be used to attach them to such a session.